**Q: Which Azure role does the gateway's identity need to call Microsoft Foundry?**

For a Claude apps gateway with a `foundry` upstream, which is the entry in `gateway.yaml` that sends inference to Microsoft Foundry, grant the gateway's identity one of two RBAC roles: `Foundry User` or `Cognitive Services User`. Either one satisfies the requirement, so you don't need both. Assign the role on the Microsoft Foundry resource, the one that the upstream's `resource` field names. With `auth: { use_azure_ad: true }`, the gateway's identity resolves through `DefaultAzureCredential`, for example a Managed Identity on AKS, ACI or App Service.